The timing of virtual camera setup is spelled out in a code comment in the Zoom plugin's Windows Meeting SDK video bot (anthropics/knowledge-work-plugins): "Create video source BEFORE joining". The bot calls `CreateMeetingService(&meetingService)` first and `meetingService->Join(joinParam)` last. Between them it constructs the custom video source, fetches the helper with `GetRawdataVideoSourceHelper()`, and registers the source through `setExternalVideoSource`.

```cpp
IZoomSDKVideoSourceHelper* helper = GetRawdataVideoSourceHelper();
helper->setExternalVideoSource(videoSource);
```